A mobile developer named Tomás has two helper agents in Claude Code on Amazon Bedrock: one on Haiku 4.5 that searches his codebase and one on Opus 4.5 that reviews changes. He wants their actions vetted before they run, and he hasn't updated Claude Code in a while.

The vetting is part of auto mode, in which Claude Code asks Amazon Bedrock by default to check Claude's actions before execution. For subagents, which is what his helpers are, both the model and the Claude Code version matter. Checks for subagents on Haiku 4.5 and Opus 4.5 require Claude Code v2.1.341 or later, so Tomás keeps both models and updates to at least that version.

Updating wouldn't be the answer for a subagent on Sonnet 4.5, Opus 4.1, or an older model. Claude Code doesn't request checks for those, and their `model` field needs a newer model's full ID.